**Designing human sign-off for a Claude Fable 5.2 agent. Any wording advice for the replies and for the rules?**

Be specific in both. When approving, name the action: "Yes, run the migration on the staging database" works better than "continue", "go" or a thumbs-up. In the system prompt, list the particular actions you want double-checked instead of broad categories. Anthropic tested simulated tasks where nobody was present to approve, using a rule that put "sending messages to people outside this conversation" among steps needing approval. Claude Fable 5.2 then held back about half of its routine requests to colleagues and other teams, so a loosely worded rule can stall ordinary work you never meant to gate.